# Which structure holds the setting? A guide for the Zoom Meeting SDK on Windows

Two parameter structures in the Zoom Meeting SDK for Windows hold many of an app's settings: `InitParam` (declared as `tagInitParam`) and `JoinParam4WithoutLogin`. This guide, based on the Windows reference in the partner-built Zoom plugin from Anthropic's knowledge-work-plugins repository, shows where each setting belongs.

**Is it a URL, the language or an option set?** Use `InitParam`. The web domain "https://zoom.us" goes in `strWebDomain` and the support URL in `strSupportUrl`. Language is `emLanguageID`, an `SDK_LANGUAGE_ID` such as `LANGUAGE_English`. Raw data options are `rawdataOpts` (`RawDataOptions`), and config options are `obConfigOpts` (`ConfigurableOptions`).

**Is it about logs or crashes?** Also `InitParam`. Set `enableGenerateDump` for crash dumps and `enableLogByDefault` for logging. `strLogFileFolder` takes a custom log folder path, and `uiLogFileSize` takes a size in MB, with 5 as the default.

**Does it identify the meeting or the participant?** Use `JoinParam4WithoutLogin`. It holds `meetingNumber` as a `UINT64`, plus `psw` for the meeting password, `vanityID` for the personal link name, `userName` for the display name and `customer_key`.

**Is it a token or access key?** The same join structure has `webinarToken`, `userZAK` (Zoom Access Key), `onBehalfToken` and `app_privilege_token`, the app privilege token used for raw data.

**Does it control what happens on joining?** The join structure's booleans apply:

```cpp
bool isVideoOff;                    // Start with video off
bool isAudioOff;                    // Start with audio off
bool isDirectShareDesktop;          // Share desktop directly
bool isAudioAutoConnect;            // Auto-connect to audio
bool isAutoRecording;               // Auto-start recording
```

String fields in both structures share one type, `const wchar_t*`.